Making a computer-use agent more reliable and cost-effective involves patterns beyond the deliberately minimal Anthropic Computer Use Demo. Those patterns include trajectory recording, a sandboxed shell, batched tool calls, server-side compaction, prompt caching, image sizing and pruning, and explicit tool definitions. To see them, the demo's README directs readers to a companion project that needs no container, runs natively on macOS and accompanies Anthropic's computer-use best-practices guide: the Computer Use Best Practices quickstart.